**Why is a dependency missing when I run the Bedrock example that lists available models?**

*I installed Anthropic's SDK for Amazon Bedrock's `bedrock-runtime` endpoint, then tried Anthropic's example for listing available models. It wants some other package. What did I skip?*

That example also needs AWS's own Bedrock client, which is a separate install in TypeScript, C#, Go, Java and Ruby. Add the one for your language:

- TypeScript: `npm install @aws-sdk/client-bedrock`
- C#: `dotnet add package AWSSDK.Bedrock`
- Go: `go get github.com/aws/aws-sdk-go-v2/service/bedrock`
- Java: add `software.amazon.awssdk:bedrock` to your build
- Ruby: add `gem "aws-sdk-bedrock"` to your `Gemfile`

Ruby users should watch the names, because `aws-sdk-bedrock` is a different gem from the `aws-sdk-bedrockruntime` gem used in the basic setup.